The `agent` parameter of session creation in Claude Managed Agents tells the session which pre-created agent to run, and it accepts three forms. A plain string agent ID selects the agent's latest version. An object of the shape `{"type": "agent", "id": ..., "version": ...}` pins the session to an explicit version. An object with `"type": "agent_with_overrides"` replaces parts of the agent's configuration for that single session only.